Every click on the sign-in button restarts the same sequence, whether the user is new or returning. It opens with a redirect that carries a code challenge (the hash of a random secret called the code verifier) and closes with an account being created or linked, five steps in total. The app's back end does all five, trading messages with the browser and with `auth.claude.com`. This three-participant exchange is the Sign in with Claude flow, offered on Claude Platform as a Beta Service whose behavior can still change.